The sample prompt for Claude Academy's "Reconcile headcount" use case in Claude Cowork names the three data sources, the matching keys, the differences to list, and the destination for the output. It is run with the working folder `FY26-Close / Headcount / March`; GL stands for general ledger and FTE for full-time equivalent.

```
Reconcile March headcount across the Workday roster, the FY26 plan, and payroll in the GL. Match by cost center and employee ID, list every difference (unplanned hires, budgeted heads still open, roster entries with no payroll, contractors miscoded as FTE), and write the reconciliation by cost center to the close folder.
```